An insurance claims agent built on the Claude API needs one customer's coverage terms, but the only tool its developer wrote returns the company's entire policy book. Each call floods the conversation with records that have nothing to do with the claim.

The remedy lies in how the custom tools are designed. A tool's result lands in Claude's context window as input tokens, so the tool should return only what the step needs.

Narrow accessors are preferable to dumps: `get_policy(claim_id)` fetches the single relevant policy, whereas `get_all_policies()` returns everything. For tools that can return many records, the developer adds scoping parameters such as `limit`, `fields` and `date_range`. With those available, the model can ask for fewer rows, fewer columns or a shorter period, and the results are trimmed before they ever reach the context window.